Directory sync (SCIM) removes a member from a Claude organization when the directory deletes that person, but not when the directory only suspends them or marks them inactive. This matters for Claude-issued auth (beta), the Enterprise-managed auth identity source on Team and Enterprise plans, because Claude signs current organization members in to connectors. When someone leaves, the admin should check that the person no longer appears in the Claude member list.